# `forkSession()` in the TypeScript Agent SDK

`forkSession()` copies a session's transcript into a new session. It belongs to the TypeScript Agent SDK, installed as `@anthropic-ai/claude-agent-sdk`, and it lets you take a conversation in another direction while the original session stays unchanged. The required `sessionId` is the UUID of the session to fork, an optional `ForkSessionOptions` object follows, and the promise resolves to a `ForkSessionResult`.

```typescript
function forkSession(
  sessionId: string,
  options?: ForkSessionOptions
): Promise<ForkSessionResult>;
```